Git tags on a Claude Code plugin's releases are what dependency version ranges resolve against. Another plugin can list yours in the `dependencies` array of its `plugin.json` together with a semver `version` range, and that range is matched using your tags. An author whose plugin is depended on this way should therefore tag every release in git. The shell command `claude plugin tag`, run from the plugin directory, creates the tag.